Lucan, a data engineer, edits a saved script that coordinates many agents. He adds an `import()` call to pull in a parsing library so the script can read some files itself, and the run fails before any agent starts.

The script is a Claude Code dynamic workflow, and two runtime limits apply. A workflow can't load modules: its body is plain JavaScript, and any script containing `import()` fails ahead of the run. The workflow itself also has no direct access to the filesystem or shell. Its agents do the reading, writing, and command running, while the script coordinates them.

Lucan removes the `import()` and puts the library work into an agent's task through `agent()`, which spawns one subagent:

```javascript
const summary = await agent('Use the parsing library in this repo to read the files under data/ and summarize their columns.')
```